Claude Opus 5.6 won an internal comparison for an esports scouting assistant, and the team wants to stay on AWS. Analysts discuss a whole season in one thread, so old matches should shrink to a summary while Claude's reasoning about recent ones survives.

The feature for that is compaction and preserved thinking, in beta: the API writes the summary, and thinking blocks in kept turns can stay valid. AWS has two routes to it, and their model lists differ. Claude Platform on AWS lists Claude Opus 5.6, Claude Sonnet 5.6 and Claude Fable 5.2. Amazon Bedrock lists none of the three; its list is Claude Fable 5.1, Claude Opus 5.5, Claude Sonnet 5.5 and Claude Haiku 5.5.

To keep Claude Opus 5.6, the team calls the Messages API on Claude Platform on AWS and sends the `compact-2026-09-04` beta header.